**Q: We don't want to ban mods in Claude Code, only keep them within bounds. What are the middle-ground policies?**

There are two, both set in managed settings. To allow any mod from marketplaces you approve outside claude.ai, set a marketplace allowlist without `skills-dir`, set `disableSideloadFlags` to `true`, and stop plugins synced from claude.ai.

To allow any mod while your own mod checks the others, install your mod and list it in `prependPlugins` together with `sec-default@builtin`, the built-in guard:

```json
{
  "extraKnownMarketplaces": {
    "acme-tools": {
      "source": { "source": "directory", "path": "/opt/acme/claude-plugins" }
    }
  },
  "enabledPlugins": { "acme-guard@acme-tools": true },
  "prependPlugins": ["acme-guard@acme-tools", "sec-default@builtin"]
}
```

Here `acme-guard` runs first with the guard after it. Neither policy sandboxes a mod; an allowed mod runs as the user.